**Q: Our company is choosing between the two Google Cloud offerings of Claude and Foundry hosted on Anthropic. Does the choice affect whether our app can ask Claude to summarize a long conversation at a moment we pick?**

No. The feature you're describing is on-demand compaction: your application sends a request with the `compaction` parameter, and Claude returns a summary block in place of a reply. It is in beta through the Messages API on Claude Models on Google Cloud (Anthropic managed), Claude Models on Google Cloud (Google managed), and Microsoft Foundry (hosted on Anthropic), and all three support an identical list of models for it. Watch the Foundry variant, though. Microsoft Foundry (hosted on Azure) is a separate case with a shorter model list. The feature requires the `compact-2026-09-04` beta header.